Five steps carry an investment thesis from definition to summary in one of Anthropic's equity-research skills. The order runs: define or load the thesis, record developments in an update log, maintain a thesis scorecard, list upcoming events in a catalyst calendar, and produce the output. This sequence is the workflow of thesis-tracker, found in the equity-research vertical plugin of the anthropics/financial-services repository on GitHub.